Desktop extensions and web connectors are Claude's two connector types, and the choice between them depends on where the work lives. In most cases a desktop extension, which runs locally through the Claude Desktop app, is the fit for local files and tools on the computer. A web connector is generally the fit for a service hosted on the internet, with Notion and Slack as examples.